At about 10–60 seconds for each binder–target complex and each seed, refolding candidates takes more time than any other stage of a binder campaign. A cheap first screen keeps that cost down: the full batch goes through a single fast predictor with a single seed, and only the survivors get more seeds and slower predictors. Larger cards and extra host memory are needed mainly by predictors based on alignments or on diffusion. This guidance covers step 3, complex re-prediction, in the binder-gauntlet step catalogue (anthropics/life-sciences).